Suppose a member of a shared Claude project needs to change its instructions and knowledge, update member settings, and contribute actively. On a Team or Enterprise plan, that member needs the "Can edit" permission level. A member who only needs to see the contents, knowledge, and instructions and to chat in the project can be given "Can view," which does not allow editing.